**How Claude gets a background task's output in the TypeScript Agent SDK**

To see what a background task produced, Claude opens the task's output file with `Read`, the tool that reads files from the local filesystem. A dedicated tool once fetched output from running or finished background tasks. That tool was `TaskOutput`, and it has been gone since Claude Code v2.1.277, along with the `TaskOutputInput` type. Developers who listed `TaskOutput` in `disallowedTools` or in a deny rule should know that such an entry is silently ignored, so it blocks nothing and produces no warning.